**`teammateMode` values in Claude Code**

`teammateMode` chooses where Claude Code shows agent team teammates. It takes one of four strings:

- `"in-process"`, the default, runs teammates inside your main terminal pane.
- `"auto"` uses split panes when you're running inside tmux, or inside iTerm2 with `it2` on your `PATH` or tmux installed, and in-process otherwise.
- `"tmux"` uses split panes on macOS, Linux, or WSL, through tmux or iTerm2 as detected from your terminal.
- `"iterm2"` uses iTerm2 native split panes through the `it2` CLI.